Tired of approval prompts stalling an overnight job, Ben switches them off. He reasons that the sandbox will still contain whatever the agent runs. His Python Agent SDK options now look like this:

```python
options = ClaudeAgentOptions(
    sandbox={"enabled": True, "allowUnsandboxedCommands": True},
    permission_mode="bypassPermissions",
)
```

This pairing is dangerous. `allowUnsandboxedCommands` lets the model request to run a command outside the sandbox by setting `dangerouslyDisableSandbox: True` in the tool input. With `permission_mode` set to `bypassPermissions`, the model can execute such commands autonomously without approval prompts, apart from the actions that no mode auto-approves. In effect it can escape sandbox isolation silently, and those commands have full system access.

Deleting the key doesn't help, because `allowUnsandboxedCommands` defaults to `True`. Ben can set it to `False`, or use `permission_mode="default"` with a `can_use_tool` handler that validates these requests.